**What fetches new plugin versions in the background in Claude Code**

New versions of a Claude Code plugin can be fetched in the background, without the user running an update command. Whether that happens is controlled on the side of the person who uses the plugin, and it is set separately for each marketplace, the JSON catalog that a plugin is installed from. The name of this per-marketplace, user-side setting is auto-update.